Marta's team has one firm rule: work isn't done until the test suite passes. She has written that rule in capital letters in her instructions to Claude Code, yet she still reruns the tests herself after every long session because she can't be sure it held.

Hooks are the Claude Code feature for this. They enforce non-negotiable rules, the ones that cannot be skipped, and they can gate turns on real test results. With such a hook, the actual outcome of her test suite is the gate. Marta keeps general instructions in a lean CLAUDE.md and moves the must-pass rule into a hook. The Claude Academy course Claude Code in Action covers hooks twice: for enforcing rules when configuring Claude, and for test gating when verifying work.